**Missing cost code: possible explanations**

You expected a cost code on a Claude Enterprise remote session, and the Claude Compliance API shows none. Perhaps nobody set one. Other possibilities include a session that belongs to a project, one kept under a customer-managed encryption key, and an organization without eligibility for tags; further cases may exist. The transcript response can't settle the project question, as it always reports a `null` `claude_project_id`, whereas the remote session list endpoint can. All of these situations yield the same value, `"tags": {}`.